**`mkdir` and `chown` for `/mnt/memory` before the worker starts**

This `mkdir` and `chown` pair prepares a host for memory stores in Claude Managed Agents self-hosted sandboxes (beta):

```bash
sudo mkdir -p /mnt/memory && sudo chown "$USER" /mnt/memory
```

The first half creates the parent directory for all stores. The second half makes it writable by the user the worker runs as. Run it before you start the worker. Skip it on macOS, where the read-only root volume blocks creating `/mnt` and a separate setup applies.